**Observing broken thinking without altering model input**

Real traffic is the best place to spot code that rewrites past turns, provided the observation changes nothing for the model. For Claude's preserved thinking, the method is to add only the check's header, set neither `drop_block` nor `error`, and log the `thinking_mismatch_allowed` entries that come back. `drop_block` could remove more than these entries show, so the count is a floor. Models that enforce by default return a 400 instead, which rules the method out on Claude Fable 5.2, Claude Mythos 5.2, the 5.6 models, and Claude Mythos 5.1 on the Claude API, Vertex and Foundry.